**`tool_result` blocks in a refusal message to Claude Opus 5.6**

Error `tool_result` blocks come first in the `user` message that tells Claude Opus 5.6 a safety classifier stopped its response. Include one for each tool call that didn't run, then the note explaining the stop. The placement changes if you kept none of the stopped response in the conversation. In that case, append the note to your last `user` message as a `text` block at its end.